**Q: We produce a weekly show and will end up with lots of clips. I gather the OpusClip plugin has tools for grouping them and even exporting a group. Is that so?**

It is. In the OpusClip plugin for Claude, which turns long videos into short clips, the groups are called collections, and five listed tools deal with them:

```
opusclip_create_collection
opusclip_list_collections
opusclip_list_clips_in_collection
opusclip_add_clip_to_collection
opusclip_export_collection
```

Going by the names, they cover creating a collection, listing your collections, listing the clips inside one, adding a clip to one, and exporting one. The export tool you had in mind is `opusclip_export_collection`. Organizing clips into collections is one of the capabilities named in the plugin's Claude marketplace description.